**Incident review: a build script rewrote the date in a Claude API beta name**

*What happened.* A Python service calls the Claude API with the context editing beta, whose documented name is `context-management-2025-06-27`. A new build step searched configuration files for date strings and replaced each one with the day of the build. The first deployment after that change sent a beta name that nobody had documented, and the calls that carried it came back as `400` errors.

*Wrong assumptions.* The script's author took the suffix for a timestamp that the team owned. It is the beta's release date, June 27, 2025 in this case, and it belongs to the name. A second engineer expected the API to skip a value it didn't recognize and serve the request anyway. The Claude API rejects the whole request instead, with a message that suggests consulting platform.claude.com/docs or retrying without the header.

*Diagnosis.* The on-call engineer read `error.message` in a failed response. That string opens with "Unexpected value(s)" and then quotes the rejected name in backticks, which exposed the altered date at once. Her first log query looked for `request_id` inside the `error` object and found nothing, because that field, whose value starts with `req_`, sits at the top level of the body.

*Fix.* The name was copied again, whole, from the feature's documentation and excluded from the rewrite step:

```python
client = Anthropic()

response = client.beta.messages.create(
    model="claude-opus-5-6",
    max_tokens=1024,
    messages=[{"role": "user", "content": "Hello, Claude"}],
    betas=["context-management-2025-06-27"],
)
```

The Python SDK turns the `betas` list into the `anthropic-beta` header, so an entry in that list must be as exact as a header written by hand.